**`agent_id` in List Agent Versions (Amazon Bedrock)**

`agent_id` is the only path parameter of List Agent Versions, the beta Managed Agents endpoint of the Claude API on Amazon Bedrock. Its type is string, and it holds the ID of the agent whose versions the call lists. The value replaces the `{agent_id}` placeholder in the request path:

```
GET /anthropic/v1/agents/{agent_id}/versions
```

An agent ID looks like `agent_011CZkYpogX7uDKUyvBTophP`.